`old_str` is the search text of the `str_replace` command in the Claude API memory tool, and it has to match the file verbatim in exactly one place. With zero matches or several, your application, which executes the command, leaves the file unchanged and reports why. The recommended message for no match is:

```text
No replacement was performed, old_str `{old_str}` did not appear verbatim in {path}.
```

For repeated matches, the recommended message lists the lines involved:

```text
No replacement was performed. Multiple occurrences of old_str `{old_str}` in lines: {line_numbers}. Please ensure it is unique
```